**Q: I want to add compaction to the agent I'm building on the Claude API, and I'm not sure where to start. Is there a shortcut to reading through all the documentation myself?**

There is, provided you work in a tool that has the claude-api skill, Anthropic's package of Claude API expertise for Claude. Give Claude this request:

```
Add context compaction to my agent.
```

The skill responds by walking you through the compaction primitives, meaning the basic building blocks for compaction, and the agent patterns described in Anthropic's docs. Anthropic frames it as a walkthrough, so you are guided through that documented material with your own agent as the goal.